**Q: What's the header at the top of the commercial-legal NDA triage, and why might a colleague's look different from mine?**

It is the work-product header. For all three results, GREEN, YELLOW and RED, the nda-review skill in Anthropic's commercial-legal plugin (claude-for-legal repository) tells Claude to prepend the header found in the `## Outputs` section of `~/.claude/plugins/config/claude-for-legal/commercial-legal/CLAUDE.md`. Each output template starts like this:

```markdown
[WORK-PRODUCT HEADER — per plugin config ## Outputs]

## NDA Triage: [Counterparty]
```

The header differs by user role, which is set in the `## Who's using this` section of the same file. A colleague configured with a different role can therefore see a different header.